Two issuer URLs appear when a Keycloak administrator registers a client for a self-hosted Claude Managed Agents deployment, and they play different parts. The deployment's issuer URL must not serve as the client ID. The realm's issuer URL, for example `https://keycloak.example.com/realms/tickets`, is the target of the **Custom audience mapping** from the deployment's provider, set on the **Advanced** tab. The same client allows that provider, runs no flow except **JWT Authorization Grant**, and has **Client authentication** enabled with **Signed JWT** selected.